**Does the Claude apps gateway charge long Haiku prompts differently?**

*One of our developers sends very large prompts to Claude Haiku 5.5 through our Claude apps gateway. Does the spend meter use one flat rate for those?*

Not at list price. Claude Haiku 5.5's list price has a higher rate for prompts over a token threshold. When Haiku 5.5 serves a request whose prompt exceeds that threshold, a gateway server running Claude Code v2.1.293 or later prices the whole request at the higher rate, not only the tokens past the line. Input tokens, cache reads, and cache writes all count toward the threshold, so a heavily cached prompt can still cross it. The exception is a request that matches one of your `pricing.overrides` rows: that row's rates apply at any prompt length, unless the row sets `long_prompt`.